Amara builds tooling for a university mathematics group. The researchers want one specific reasoning setting for difficult proofs, and she has to confirm that a model offers that exact setting before she writes it into their configuration.

Each effort level gets its own answer in the `anthropic_models` data source of the Anthropic Terraform provider. Under `items.capabilities.effort`, the levels `low`, `medium`, `high`, `xhigh` and `max` are nested objects, and each contains a read-only Boolean called `supported`. That Boolean is where support for an individual level is read.

For the two levels her group asked about, Amara checks:

```text
items.capabilities.effort.xhigh.supported
items.capabilities.effort.max.supported
```

The first tells her whether the model supports the `xhigh` effort level, and the second does the same for `max`. She doesn't substitute the parent's `items.capabilities.effort.supported`, which is a different attribute covering the effort capability and not a named level.